**Q: I tried a pretrained-only language model and it barely followed my instructions. Was it broken? Claude is supposed to start from the same kind of thing.**

Probably nothing was broken. Pretraining teaches an autoregressive model, the kind underlying Claude, to predict the next word of a document. A model with only that training is not inherently good at answering questions or following instructions, and coaxing the behavior you want out of it often demands deep skill in prompt engineering.

Two refinement techniques close the gap: fine-tuning (further training on additional data) and RLHF (reinforcement learning from human feedback). They make pretrained models more useful across a wide range of tasks. Claude is based on a large language model that has been through both.